**One model for planning and for execution**

Planning subtasks and completing them are separate roles in the orchestrator-workers pattern, yet the Claude Cookbook recipe for it (December 19, 2024) assigns a single model to both. Its Python code picks `claude-sonnet-5-5` as a fast, capable option for orchestrator and workers alike, and records the choice in one line, `MODEL = "claude-sonnet-5-5"`.